**Proposal: get notified when an encryption key or storage bucket breaks**

*Problem.* Our team wants Anthropic to tell us when one of our customer-managed encryption keys stops working, or when a customer-owned storage bucket fails Anthropic's check.

*Proposed mechanism.* Register an organization webhook endpoint, which is a URL we host and Anthropic sends events to about our organization as a whole. The feature is in beta on the Claude API, and its beta header is `webhooks-2026-10-07`.

*Subscriptions.* An endpoint gets only the event types named in its `enabled_events`, which we can set when creating the endpoint or change in a later update. Two groups matter here:

- Encryption key events say that our key management service (KMS) keeps refusing a customer-managed key, or that the key works again.
- Customer-owned storage events say that a bucket failed the check Anthropic runs daily, or passed it again.

*Tooling.* Endpoints live under `/v1/organizations/webhooks` in the Admin API. The Claude Console covers only some event types, so our automation should target the Admin API.

*Eligibility risk.* If organization webhooks aren't turned on for us, requests come back as `404`. Three cases decide access, and the first match wins:

1. With HIPAA readiness enabled, an organization can't use the feature at all.
2. Otherwise, an organization that can use customer-managed encryption keys already has it.
3. Every other organization must request access from its Anthropic account team. Having only customer-owned storage falls in this case.

We can use customer-managed keys and don't have HIPAA readiness enabled, so case 2 applies and no access request is needed.